**I deleted `permissions.blockReadsOutsideWorkingDirectories` from my settings, but Claude Code's file tools are still blocked. Permission edits are supposed to reload on save, right?**

Most `permissions` edits do apply to a running Claude Code session, but this key is an exception. When you remove `permissions.blockReadsOutsideWorkingDirectories` mid-session, the file tools keep enforcing the block in that session.

Lifting it takes two steps, in order. Start by removing the key from every settings file that sets it, so check more than the one file you already edited. Then restart each running session, since any session left open keeps the block.